Sample size determination is written up at 9.2 of the protocol, between the statistical hypotheses at 9.1 and the populations for analyses at 9.3. The statistical analyses come fourth, at 9.4, and open with the general approach followed by the analysis of the primary efficacy endpoint or endpoints. In the clinical-trial-protocol skill of Anthropic's anthropics/healthcare repository, the template `FDA-Clinical-Protocol-Template.md` gathers these four parts as Section 9, Statistical Considerations.